# Decision guide: giving Claude access to webpages and screens

Four tools in the Claude API reach web or on-screen content. Two questions separate them: what the task is, and who runs the call.

**Who runs it.** Claude API tools come in three groups. For your own tools, you write the schema and your application runs every call. For Anthropic-schema client tools, Anthropic publishes the schema and trains Claude on it, yet your application still performs each call and returns the outcome in a `tool_result` block. Server tools run on Anthropic's infrastructure and need no handler code from you.

**What the task is.**

- *You need information from beyond the knowledge cutoff.* Choose the web search tool, a server tool that searches the web and supplies cited sources.
- *You have a specific page or PDF and want all of it.* Choose the web fetch tool. This server tool retrieves the full content of specified webpages and PDF documents.
- *Claude must move through a site and interact with it.* Choose the browser use tool, an Anthropic-schema client tool that navigates, reads and interacts with webpages in your own browser environment.
- *The work happens on a desktop.* Choose the computer use tool, another Anthropic-schema client tool, which takes screenshots and controls the mouse and keyboard in a desktop environment.

With the Python SDK, web search takes one entry in `tools`:

```python
client = anthropic.Anthropic()
response = client.messages.create(
    model="claude-opus-5-6",
    max_tokens=4096,
    tools=[{"type": "web_search_20260209", "name": "web_search"}],
    messages=[{"role": "user", "content": "What is the latest on the Mars rover?"}],
)
print(response.content)
```

The cited results arrive in that same response. Browser use and computer use ask more of you, because your code carries out each action that Claude requests.